**The printed key doesn't match the saved key**

Curious whether her setup worked, the developer of an aquarium-maintenance scheduler has the agent echo its API key variable. The output is a meaningless string, nothing like the key she saved, yet calls to the supplier succeed.

This is how `environment_variable` credentials behave in Claude Managed Agents (beta). The credential is stored in a vault, and the sandbox holds only an opaque placeholder under the variable's name. The real value replaces the placeholder at egress, as the request leaves the sandbox, so the agent and any local code never see the secret.

The type fits her client because it sends the value verbatim in an outbound request. The value must also sit in a part of the request that the credential's `injection_location` enables: `header`, `body`, or both. Environment variable credentials are not yet supported with self-hosted sandboxes.